Claude Fable 5.2 is a model in the current Claude lineup with base prices of $8 per million input tokens and $40 per million output tokens. It has a 1M-token context window and a maximum output of 128K tokens on the synchronous Messages API. Adaptive thinking, where the model decides how much to think, is always on. The effort parameter defaults to `high` on the Claude API, and the reliable knowledge cutoff is June 2026.